Sub-agents in the Claude Agent SDK (Python) are a form of context engineering, which here means controlling what ends up in the main agent's context window. Each sub-agent works in an isolated context of its own, and its tool calls, back-and-forth and dead ends remain there. The main agent's window stays clean because it gets only the findings. In the Agent SDK workshop's briefing demo, the main agent sees what the `researcher` sub-agent found, not the twelve tool calls and three dead ends it might have taken to get there.